**Q: Once a customer's Claude API requests stop going through EFS, whose storage and retention settings apply? And is their bucket disconnected?**

The settings come from the workspace that now receives the requests. Your workspace without Enterprise Frontier Safeguards (EFS) applies its own storage, retention and Anthropic Human Review settings, and it makes no use of the customer's own bucket or key.

Moving traffic doesn't disconnect anything. For a customer with a customer-held bucket, the bucket and any key remain attached to their linked workspace, the workspace tied to their user profile. Requests sent through the workspace without EFS just don't use them.